**Banks already have financial models. Why wouldn't Pacific Community Ventures just use one of those?**

CEO and President Bulbul Gupta answered this in June 2026 by pointing to why lenders like Pacific Community Ventures (PCV) exist. Community development financial institutions (CDFIs), she said, were intentionally created as an industry about 35 years earlier to meet low- and moderate-income entrepreneurs and communities that banks have historically excluded or don't write small enough checks to reach. Bringing in a model based on what traditional finance considers successful would, in her view, disrupt the whole point of the field's existence. PCV has instead been working out how to train a financial model on its own inclusive lending data, one Gupta described as "designed for us, by us, with us."